Up to 80% of a financial advisor's time is estimated to go to administration. The work includes moving data between platforms, keeping CRM entries current, writing follow-up emails and recording meeting notes, while client data sits in several siloed and outdated systems. The stated consequences are slower advisors, limited growth for their firms and less access to expert advice for millions of families. This estimate and diagnosis come from Anthropic's case study on Nevis, where they describe the problem that the Nevis wealth management platform sets out to solve.